**Q: I have `Bash(*)` allowed, so Claude Code shouldn't ask about any shell command. Why am I seeing `Dangerous rm operation not ruled out`?**

A broad allow rule doesn't cover this case. That reason appears when the shell may read a command differently than Claude Code parsed it. Claude Code then handles the command as a critical-path removal, the same treatment as an `rm` aimed at a protected directory like your home directory, with the outcome set by your permission mode.

None of these can approve it: a `Bash` or `Bash(*)` allow rule, the sandbox's auto-allow mode, or a `PreToolUse` hook returning `"allow"`. Read the command, then approve the prompt. If Claude Code denied it instead, you can run the command in your own shell.